**Q: First time setting up Cowork monitoring. What does the form ask for?**

The Cowork item under **Monitoring** in **Organization settings > Data and privacy** (Team and Enterprise plans) has five fields for the OpenTelemetry (OTel) export:

| Field | What to enter | Example |
| - | - | - |
| **OTLP endpoint** | The URL of your OpenTelemetry collector | `https://collector.example.com` |
| **OTLP protocol** | The transport protocol | `http/json` or `http/protobuf` |
| **OTLP headers** | Headers that authenticate to the collector | `Authorization=Bearer your-token` |
| **Resource attributes** | OTel resource attributes added to exported events | `deployment.environment=prod,team=platform` |
| **Content capture** | Optional; content included on top of metadata | **Tool inputs** |

After saving, start a new Cowork session, since sessions already running can keep the earlier configuration.